A translation platform is waiting on a publisher that applied to Anthropic, and nobody knows whether the application went through.

For customers who apply to Anthropic for Enterprise Frontier Safeguards (EFS), the platform retrieves the user profile on a schedule. With the Python SDK, where `profile_id` is the publisher's user profile ID:

```python
client = anthropic.Anthropic()

profile = client.user_profiles.retrieve(profile_id)

print(profile.programs)
```

The platform checks three feature statuses: `storage`, `cmek` and `human_review_exemption`. All three turn `active` once two things have happened: Anthropic approved the customer, and the customer accepted the EFS terms in the Verification Portal.

Polling has a blind spot, because the response might not show a decline. If the statuses haven't changed, the platform asks the publisher where its application stands.